# How to Install the Anthropic Terraform Provider and Find Your Organization's ID and Name

Anthropic's Terraform provider lets you manage your Anthropic organization and your Claude Managed Agents resources as code. These steps cover installing it and identifying the data source that reports your Organization's details.

**1. Use the official address.** Your Terraform configuration must refer to the provider with this value:

```hcl
source = "anthropics/anthropic"
```

No other source address is official. The address matters because a provider runs with access to your Anthropic credentials, and one installed from any other address could read them.

**2. Install the provider.** Run the following command, which fetches the provider from the Terraform Registry for any configuration that uses the address above:

```sh
terraform init
```

**3. Choose the attribute you need.** The provider's `anthropic_organization` data source exposes two attributes. Read `id` when you want the ID of the Organization, and read `name` when you want the name of the Organization. Each one has the type String, and each is read-only, so your configuration consumes the value instead of assigning it.

**4. Allow for beta changes.** The provider is public beta, pre-release software. Anthropic states that continued development may bring breaking changes that require you to update your configuration.

**5. Report problems.** Anthropic invites suggestions, bug reports, feature requests and general thoughts as issues filed in the GitHub repository `anthropics/terraform-provider-anthropic`.